**Self-test: three rejected `thinking` configurations on the Claude API**

Adaptive thinking lets Claude decide whether a request needs reasoning. Extended thinking is the deprecated form. Each request below returns a 400 `invalid_request_error`. Name the cause before reading the answer.

**1.** The request contains:

```json
{"thinking": {"type": "adaptive", "budget_tokens": 8000}}
```

*Answer.* The error is `thinking.adaptive.budget_tokens: Extra inputs are not permitted`. A token budget has no place in adaptive thinking. Delete `budget_tokens` and set effort instead.

**2.** The request contains:

```json
{"thinking": {"type": "adaptive", "display": "updates"}}
```

and names no beta.

*Answer.* The message has the form `thinking.{type}.display: Input should be 'summarized', 'omitted'`. The `display` field controls what the response shows of the thinking. Its value `"updates"`, for progress updates, is accepted only with the `thinking-display-updates-2026-08-18` beta. Add the beta, or switch to `"summarized"` or `"omitted"`. An unknown value such as `"summary"` triggers the identical message, so check the spelling too.

**3.** The request contains only:

```json
{"thinking": {"type": "adaptive"}}
```

and the reply reads `adaptive thinking is not supported on this model`.

*Answer.* The configuration is well formed, but the chosen model has extended thinking and nothing else. Because extended thinking is deprecated, the lasting fix is a model with adaptive thinking. Extended thinking keeps the application running until that move.

**Bonus.** How could question 3 have been caught before sending?

*Answer.* Look the model up in the Models API and read `capabilities.thinking.types`, which lists the thinking type values that the model accepts.